British spelling was the brief, but the prompt in a tea merchant's bulk job never says so, and 5,000 newsletter snippets are already being processed by Claude. The developer looks for a way to patch the prompt in place.

None exists. Once submitted, a batch in the Message Batches API (asynchronous processing of Messages requests) cannot be modified. Changing it means canceling the current batch and submitting a new one. In Python:

```python
import anthropic

client = anthropic.Anthropic()

message_batch = client.messages.batches.cancel(
    "msgbatch_01HkcTjaV5uDC8jWR4ZsDV8d",
)
print(message_batch)
```

Cancellation might not take effect immediately. The batch's `processing_status` first shows `canceling` and later `ended`, and it might contain partial results for requests processed before the cancellation. The developer then corrects the prompt and submits the requests again with `client.messages.batches.create(...)`.